Marek, a data engineer, likes to launch Claude Code with `--remote-control`. He wants Claude to run its pipeline checks in parallel from a single script, yet the session reports `it doesn't work in background jobs`.

He is trying to use Code Mode, the experimental feature in which Claude writes JavaScript that makes several tool calls and Claude Code runs it. Remote Control is unavailable with Code Mode, and a Code Mode session can't be turned into a background session. The fix is to start a new session in the foreground, without `--remote-control`.

The same reason can appear in a second place. If Marek works with teammates in an agent team and sees it in a teammate's split pane, he switches to the in-process display mode, which lets teammates run in Code Mode.